**What pass/fail condition should a prefix check test use when my sessions switch Claude models partway through?**

Filter on the reason, not on the array's length. With the `thinking-binding-controls-2026-08-01` beta header, Claude API responses report dropped or mismatched thinking blocks in `input_transformations`. Fail the test only when an entry's `reason` is `prefix_binding_mismatch`, which signals that the content before a thinking block changed. In the Python SDK:

```python
entries = response.input_transformations or []
assert not any(
    entry.type in ("thinking_dropped", "thinking_mismatch_allowed")
    and entry.reason == "prefix_binding_mismatch"
    for entry in entries
)
```

Demanding an empty array would give you false alarms. After a model switch, entries with `model_binding_mismatch` or `organization_binding_mismatch` are expected, and neither reason is yours to fix.